Because his help-desk bot for Zoom chat will run with nobody signed in, a freelance developer picks the app type meant for machine-to-machine access. He then finds he can't set up a bot with it.

The API Selection Guide in the team-chat skill of the partner-built Zoom plugin (anthropics/knowledge-work-plugins repository) lists his assumption as a misconception: "I need to use Server-to-Server OAuth for bots". According to the guide, Zoom chatbots require a General App (OAuth), not Server-to-Server OAuth, because Server-to-Server (S2S) apps don't support the Chatbot feature.

The fix is to build the bot as a General App (OAuth). The bot can still run without a signed-in person, since the Chatbot API authenticates with the `client_credentials` flow, which needs no user login. With that token, the bot sends messages to `POST https://api.zoom.us/v2/im/chat/messages`.